The backend of a solar-installation quoting tool builds raw JSON bodies for the Amazon Bedrock InvokeModel API (`bedrock-runtime`). After sizing a system with Claude Sonnet 5.6, it should handle the cover-letter wording at a lower effort level. The developer is unsure where the opt-in for that beta goes.

Per-message effort changes the level for later turns through a `system` message with empty `content`. On `bedrock-runtime`, its beta value travels in the `anthropic_beta` array of the request body, not in a beta header. These are the relevant parts of the body:

```json
{
  "anthropic_beta": ["mid-conversation-output-config-2026-07-01"],
  "messages": [
    {"role": "user", "content": "Size a system for this roof."},
    {"role": "assistant", "content": "Twelve panels."},
    {"role": "system", "content": [], "output_config": {"effort": "low"}},
    {"role": "user", "content": "Write a short cover note."}
  ]
}
```

The supported models there are Claude Fable 5.2, Mythos 5.2, Fable 5.1, Opus 5.6, Opus 5.5 and Sonnet 5.6.